The Pipeline section of the business-pulse output template, in Anthropic's Small Business plugin, summarizes the state of sales deals. It reports four things: weighted pipeline with its week-over-week change, coverage as a multiple of the monthly target, the value and number of closed-won deals this week, and new deals created. A list called "Deals needing attention" then gives the deal name, its stage and the reason, which is gone cold, slipped or stalled. With nothing to flag, it states "No deals flagged this week."